At least 7x growth in usage "since late last year" was the estimate Walden Yan offered when Anthropic asked what lay behind accelerating enterprise adoption. He credited part of it to better consistency over long horizons, which lets people trust agents and leave them running longer, and part to new use cases such as security scanning and debugging. Yan is co-founder and CPO of Cognition, and the figure describes its AI software engineer, Devin.